`onRawDataFrameReceived()`, the Zoom Video SDK callback that delivers raw frames, can hand work to a separate thread. In the Zoom plugin's example (anthropics/knowledge-work-plugins), the callback checks `data->CanAddRef()`, calls `data->AddRef()` so the frame survives after the callback, and queues it. The processing thread must call `frame->Release()` once finished with the frame.

```cpp
void onRawDataFrameReceived(YUVRawDataI420* data) override {
    if (data->CanAddRef()) {
        data->AddRef();
        m_frameQueue.push(data);
    }
}

void ProcessingLoop() {
    while (m_running) {
        YUVRawDataI420* frame = m_frameQueue.pop();
        if (frame) {
            ProcessFrame(frame);
            frame->Release();  // Release when done
        }
    }
}
```